**Q: What are my options for reading events back out of Datadog? I keep seeing both v1 and v2 paths.**

The datadog-api skill in Anthropic's claude-tag-plugins repository documents a v1 query and a v2 search. `GET /api/v1/events` queries the event stream, with `start` and `end` in Unix seconds plus `priority`, `sources`, `tags` and `unaggregated`.

The v2 search is `POST /api/v2/events/search`, and its body looks like this:

```
{"filter":{"query","from","to"},"sort":"-timestamp","page":{"limit","cursor"}}
```

If query params suit you better than a JSON body, `GET /api/v2/events` runs the same v2 search through `filter[query]` and similar params. Bracketed params like that need `curl -g`.